The Anthropic C# SDK is distributed as a NuGet package, and its repository on GitHub is `anthropics/anthropic-sdk-csharp`. It includes beta support for Managed Agents on Claude Platform. The types for that feature are named `BetaManagedAgents*`, which means that each one starts with `BetaManagedAgents` and continues with a more specific name.